**Tests finished while I was sitting on Claude's wait call. Do I reply to the wait first and send the test output in a follow-up request?**

Send both in one message. In an async tool loop on the Claude Messages API, you hold a `wait` call (leave it unanswered) until a running background call finishes or the time limit passes. Either event ends the hold. The answer to the wait call and any late results, meaning the final results of calls that were running, then go out together. In Python, with `wait_id` and `tests_id` holding the two calls' IDs:

```python
messages.append({
    "role": "user",
    "content": [
        {"type": "tool_result", "tool_use_id": wait_id, "content": "A result arrived."},
        {
            "type": "tool_result",
            "tool_use_id": tests_id,
            "content": "api: 227 passed, 1 failed (test_login)",
        },
    ],
})
```

If the limit passed with nothing finished, there are no late results, and you answer only the wait call.